**After an acquisition, the AWS account needs a new home**

A museum-ticketing startup has been bought by a larger events company. The startup's AWS account is linked, in Anthropic's Verification Portal, to the startup's own Anthropic organization, and the new owners want it under theirs. The developer handling the handover expects to detach it on one side and attach it on the other.

That can't be done without Anthropic. Both unlinking a linked cloud account and moving it to another organization go through your Anthropic account team or [Anthropic support](https://support.claude.com/en/articles/9015913-how-to-get-support). The developer should contact one of them and ask for the move.

Deleting the `AnthropicVerification` role from the AWS account isn't a shortcut. That removes the verification access granted during setup, but the account stays linked, and it can't be refreshed until the access is granted again.